claude-tag-oncall, a plugin that gives @Claude Tag oncall skills in Slack, sets two evidence rules for investigations. First, every finding includes the query or link that someone can run to check it. Second, Claude is told to verify state itself before calling anything a cause or a fix, by looking at sources such as the deploy system, the flag service or the live metric. The plugin is published in the anthropics/claude-tag-plugins repository on GitHub.